**Code written for the OpenAI SDK can still pass the cost to a customer**

A back end that reaches Claude through the OpenAI SDK compatibility endpoint, `/v1/chat/completions`, doesn't need to switch endpoints for a linked customer's Claude organization to pay. The same holds for calls to the Messages API at `/v1/messages`, provided that they leave out billable code execution. No third endpoint offers this. The feature behind it is Linked billing, which belongs to Claude Platform OAuth and is in beta, so its behavior can change.